**Has Claude changed only what Fountain's product can do, or also how Fountain's team builds it?**

Both, according to Salim Jernite, Chief Product Officer at Fountain, a frontline workforce management platform. On the product side, Jernite said in Anthropic's case study: "Claude enables real-time candidate screening, automated document generation, and sentiment analysis at a scale that wasn't possible before." On the development side, Jernite said the team, partnering with Anthropic, uses AI tools like Claude Code to work at a much faster pace, to the point of launching production-ready features in days instead of weeks.